**Claude reasoned, then called my lookup tool. Where does that reasoning go in the eval trace? And are the tool arguments an object?**

For the claude-api skill's eval report, a trace file (`traces/<id>_rep<k>.json`, the per-case transcript) records each tool call as its own turn with `"role": "tool_call"`. The tool's name goes in `name`. The arguments go in `content` as a pretty-printed string, not as a nested object. Thinking that came before the call belongs in that same turn's optional `thinking` field. Whatever the tool returned gets a separate `"role": "tool_result"` turn.

```json
[
  {"role": "tool_call", "name": "find_order",
   "content": "{\n  \"order_id\": \"A17\"\n}",
   "thinking": "Look up the order first."},
  {"role": "tool_result", "content": "{\"status\": \"shipped\"}"}
]
```